**Q: What happens if I link a whole unit teacher edition instead of one lesson?**

Under the k12-lesson-differentiation skill from Anthropic's anthropics/k12-teacher-skills repository, a document of that size can't be taken in through the link. The skill explains that a fetched link lands in the conversation whole, so anything bigger than one lesson, such as a module or unit teacher edition, will not fit. When a link points at such a document, Claude is instructed to work from what your request itself says about the lesson and to confirm the specifics with you. The skill's reasoning is that topic, grade and standard carry enough to build from, just as they do when no lesson was provided and Claude proceeds after a clarifying question.